**Do I need to tidy up a split server call before saving the conversation?**

*The `web_fetch` call is in one assistant message and its result is in another. I planned to move the result up beside the call in my database. Necessary?*

No rearranging is needed. After a Claude API turn that mixes a server tool with a client tool, store the exchange in the order it happened and send all of it in `messages` on later requests:

1. `assistant`: the first response, with the `server_tool_use` and client `tool_use` blocks
2. `user`: your `tool_result` blocks
3. `assistant`: the next response, with the server tool's result and Claude's new content

That's how any other tool-use exchange accumulates. The server call and its result pair up through `tool_use_id`, so they don't have to share a message.